**Q: My Claude prompt has one tricky category of input I'm worried about, namely sarcastic tweets in a sentiment classifier. How do I call that out?**

Use two steps. First add context that highlights what Claude should watch for, then follow it with an example of that corner case. For sarcasm, the pattern looks like this:

```
Be especially careful with tweets that contain sarcasm.
For example:
<sample_input>
Oh yeah, I really needed a flight delay tonight! Excellent!
</sample_input>
<ideal_output>
Negative
</ideal_output>
```

The opening sentence names the hazard. The XML tags `<sample_input>` and `<ideal_output>` then hold a tweet whose cheerful wording hides a complaint, along with the correct label. Other corner cases can be handled the same way: state what to be careful about, then show an input and its ideal output.